Spend by project, found in Organization settings > Usage, is where Claude Enterprise organizations view spend grouped by project tags (beta), the codes they attach to projects. Projects on the new version of projects (beta) appear there as "Private project" instead of under their own names. Primary Owners, Owners, and custom roles with Analytics view and Billing view access can open this view and pick a tag from the "Group by" menu.